**Q: Zoom's `device:read:admin` is labeled "Manage device". So it can add and remove hardware too?**

The label suggests that, but the API list does not. In the classic OAuth scopes reference of the Zoom plugin for Claude (anthropics/knowledge-work-plugins), `device:read:admin` is indeed described as "Manage device", yet all five associated APIs are List or Get operations:

- List devices
- Get device detail
- Get Zoom Phone Appliance settings by user ID
- Get ZPA version info
- Get ZDM group info

Add new device and Delete device are listed under a different scope, `device:write:admin`.